**Q: Claude offered to switch File access to "Read and write" on my Linux server. That only affects this one Claude Science chat, right?**

No, it covers every chat on that machine. On a Linux machine connected with remote control (the **Add compute** command), accepting the change of **File access** from **Read-only** to **Read and write** lets Claude change files in most of your folders without asking again.

Consider the risks first. Code can change and delete files with no undo, and it can leave behind a file that later runs as you, outside the sandbox. To turn the access off, ask Claude to set it to **Read-only**. Code that is already running can keep changing files until it stops.